A screenshot lands in a chat at an elevator-maintenance company with the caption "good enough?" It shows diagnostic output from the MCP tunnel in Claude Enterprise behind the technicians' parts-lookup assistant, and one line says `OK`.

A single `OK` doesn't make a pass. The output comes from the tunnel client's `doctor` command, which shows how the client connects to Anthropic. To confirm that the client uses the HTTP forward proxy, four things must be present, two for each of the two `relay.anthropic.com` hostnames:

* A `path` line that names the forward proxy. These lines start with `SKIP`, because the `auth` check tests the connection.
* An `auth` line that starts with `OK`.

If either line is missing for either hostname, stop there, fix the cause and run `doctor` again. On a running stack, the direct route to Anthropic stays open until the check passes.